What does an organization have to do to obtain the restricted counterpart of Claude Fable 5.1? It identifies the Anthropic verification program that fits its use case and submits an application there; the Cyber Verification Program is one such program. Verification does not unlock different limits or a different price, because the underlying model, its specifications and its rates are identical to Fable 5.1. The name of this verified-only offering is Claude Mythos 5.1, with Claude API model ID `claude-mythos-5-1`.